Exactly 5,000 rows came back when a catering platform's analyst tool requested a full month of Claude organization events, and the round number made the developer suspicious. The response also held a field that the code had ignored: `has_more: true`.

On the Compliance API's Activity Feed, that value means the time window might contain more than one page of activities. There are two remedies. The first pages within the window: keep the same bounds, pass the response's `last_id` as `after_id`, and repeat until `has_more` is `false`.

```bash
curl --fail-with-body -sS -G \
  "https://api.anthropic.com/v1/compliance/activities" \
  -H "x-api-key: $ANTHROPIC_COMPLIANCE_ACCESS_KEY" \
  -H "anthropic-version: 2026-10-21" \
  --data-urlencode "created_at.gte=2026-03-01T00:00:00Z" \
  --data-urlencode "created_at.lt=2026-04-01T00:00:00Z" \
  --data-urlencode "limit=5000" \
  --data-urlencode "after_id=$LAST_ID"
```

`$LAST_ID` is the previous response's `last_id`, passed untouched. The second remedy is a smaller window, such as a day in place of a month. Raising `limit` is not an option, because 5,000 is the maximum.